Does turning off tool-input buffering in the Claude API introduce new event types to parse? It does not. The stream still opens the block with `content_block_start`, sends a series of `input_json_delta` events and ends it with `content_block_stop`. Exactly two things differ: when the input fragments arrive, and whether the API guarantees that it has validated them. The tool setting responsible for those two differences is `eager_input_streaming: true`.